`claude_code_key_creator_not_member` and `organization_on_hold` are the two error codes listed for the Claude API's beta Get a Model endpoint, `GET /v1/models/{model_id}`. Both arrive with HTTP status 400. Each code is the value of `error.details.error_code` in the response body. They are not the only possible failures: like any method of the API, Get a Model can also return the general HTTP errors.